Match recaps for an amateur football league are generated minutes after the final whistle. The developer, who is adopting Claude Opus 5.6, has to balance sharp writing against speed and a volunteer-run budget, and a friend's rule of thumb from a different model is all she has to go on.

The control for this is effort, set in the Messages API as `output_config.effort` (`outputConfig.effort` in Java and PHP, `OutputConfig.Effort` in C# and Go). A level doesn't mean the same amount of thinking on every model, so the friend's setting may not transfer.

For Claude Opus 5.6, begin at `medium`. Then test several levels on your own tasks and compare three things: quality, cost, and latency. For the league, that means running last season's match reports at `medium` first, rerunning them at other levels such as `high`, and choosing from the results.